A plant manager compares this week with last and suspects that one day of half-arrived data could distort the average. The claude-for-manufacturing plugin, in Anthropic's claude-plugins-official repository, addresses this in its pulse day record contract, which governs the history stored as one row per site per production day. The `data_complete` field is true only when the planning, production output and downtime exports each cover the whole production day.

For a record with `data_complete: false`, the reader plots a gap for every null metric on that day and plots the non-null metrics with a partial mark. It also leaves the day out of week-over-week averages and states how many days each average rests on. The contract's reasoning is that such a day is "a gap in the trend, never a zero." The manager can therefore see how many days stand behind each weekly figure.